**Generated-file ids are opaque strings**

A generated-file id (`claude_gen_file_id`) in the Claude Compliance API identifies a file that the assistant created via tool use. Treat it as an opaque string, even though the example value, 'claude_gen_file_abc123', suggests a pattern. The metadata endpoint, `GET /v1/compliance/apps/chats/generated-files/{claude_gen_file_id}`, accepts every id that `GET /v1/compliance/apps/chats/{claude_chat_id}/messages` lists under `chat_messages[].generated_files[].id`.